`view_range` is the optional input of the `view` command in the Claude API's text editor tool (`text_editor_20250728`), sent alongside the `path` of the file or directory to show. The `insert` command has two inputs of its own besides `path`: `insert_text`, the text to add, and `insert_line`, the line after which it goes. Setting `insert_line` to `0` places the text at the beginning of the file. The application reads these from `tool_use.input` and validates `path` against its project root before touching anything.